`CLAUDE_CODE_CERT_STORE` is an environment variable tied to a default that Claude Code adopted in version 2.1.101. From that release, Claude Code trusts the operating system's CA (certificate authority) certificate store by default, so enterprise TLS proxies work without extra setup. To use only the bundled CAs instead, set:

```
CLAUDE_CODE_CERT_STORE=bundled
```